**When an artifact version was made and what the artifact is called**

The moment an artifact version was created and the title of the artifact are both included in the metadata served by the Claude API compliance endpoint `GET /v1/compliance/apps/artifacts/{artifact_version_id}`. The timestamp refers to the version, arrives as a date-time string, and is named `created_at`. The artifact's name may be null, so parsers should allow for that when reading the `title` field.